**Checking project names before sharing a Claude Code impact report**

Anyone who receives a user's Claude Code impact report will see the project names exactly as they are written. The user therefore hears those names read back by the skill before sending the report anywhere, and can narrow what it covers with `/receipts for <project>`. Both the read-back and the scoping command are features of the Receipts plugin, which generates the report from the user's session transcripts.